**Fixing browser actions that go wrong**

Other browser extensions can get in the way when Claude is interacting with a webpage, so turning off any that might interfere is one remedy when Claude's actions misfire. Running the newest release of Chrome is another. A third is to reload the page and begin the task over. All three are recommended for actions that aren't working properly in the Claude in Chrome extension.